**`result.isError` in a TypeScript MCP client**

`result.isError` is the flag on a tool call result that marks a failed tool in a TypeScript Model Context Protocol (MCP) client. It needs checking after each call, because a failing MCP tool returns a result rather than throwing an exception. The "Build an MCP client" tutorial forwards the flag to Claude in the `tool_result` block:

```typescript
toolResults.push({
  type: "tool_result",
  tool_use_id: toolUse.id,
  content: toolResultContent(result),
  is_error: result.isError === true,
});
```

`result` is the value returned by `callTool`, `toolUse` is Claude's tool request, and `toolResultContent` is the tutorial's own helper.